**Four questions about resuming a Claude agent after its context is cleared**

These answers apply to agents built on current Claude models, including Claude 4.6 and later models and Claude Haiku 4.5, when a task outlasts one context window (the amount of conversation the model can work with at once).

*Should the harness always compact?* No. Compaction, where the harness condenses the context so work can continue, is one option. Consider opening a brand new window instead. Claude's latest models are extremely effective at working out where a project stands by reading the local filesystem, and in some cases that serves the task better than compaction.

*Where does a blank window find its history?* Git is a strong place to look. The log shows what has been done, and it supplies checkpoints that can be restored. Claude's latest models are especially good at following state through git from one session to the next.

*Can the new session decide how to begin?* Spell out the opening moves instead:

```text
Call pwd; you can only read and write files in this directory.
Review progress.txt, tests.json, and the git logs.
Manually run through a fundamental integration test before moving on to implementing new features.
```

In this setup, `progress.txt` holds freeform notes and `tests.json` holds structured test status.

*Who checks the work when nobody is watching?* Claude has to. The longer an autonomous task runs, the more Claude needs to confirm correctness without a person giving continuous feedback, so supply tools for verification. When the task involves a user interface, useful choices are the computer use tool, the browser use tool, or a browser automation MCP server.